An archived subagent and an archived agent lead to different outcomes for a scheduled deployment (a cron-driven agent job) in Claude Managed Agents (beta). With a subagent, the next trigger records a failed deployment run with `agent_archived_error` and pauses the deployment, a state that can be repaired and unpaused. With the deployment's own agent, the deployment is archived in the same operation. That result is terminal, no deployment run is recorded, and no further sessions are created.